**Q: Half our operators pick "Other" as the reason code. What does the morning pulse do with that?**

The morning-plant-pulse skill in Anthropic's Claude for Manufacturing plugin lists this among its edge cases. When reason codes are heavily "Other", the skill treats the situation as a coverage problem. That problem is reported as a finding of its own in the morning production report. The skill's wording is that it is "not something to smooth over."